A graduate student named Tunde has a single long Python script for testing his Claude prompt. It builds the prompt text, calls Claude, scores the answer and loops over the examples, all tangled together. Changing how answers are scored means hunting through prompt-building code.

The Claude Academy course "Building with the Claude API" structures a prompt evaluation (eval) pipeline as three Python functions, each with its own responsibility:

- `run_prompt` handles one prompt: it merges a test case with the prompt template and returns Claude's output.
- `run_test_case` runs a single test case by calling `run_prompt`, then grades the result.
- `run_eval` coordinates the whole evaluation by calling `run_test_case` for every case in the dataset and collecting the results.

With this split, Tunde edits prompt wording in `run_prompt`, scoring in `run_test_case`, and leaves the loop over the dataset in `run_eval` untouched.